After running out of attempts in Claude's identity verification flow without success, a user can ask Anthropic to look at the problem. People with questions about verification, about how the process works, or about their data can reach out the same way. The contact route for both situations is the help form, which is linked from the identity verification article in the Claude Help Center.